An internal help contact is a setting for organizations on Claude Team and Enterprise plans. It identifies the person or team inside the organization that members should go to with questions about access, seats, and the features the organization manages. The contact belongs to the organization itself, so it might be an individual colleague or a group such as the IT help desk. Primary Owners and Owners are the roles that can configure it.